Net effect is the right measure for token-trimming levers on Claude Platform, such as tool search, image resizing, context editing and compaction. These levers interact with one another and with the prompt cache, which is a byte-exact match on the prefix of a request, so a lever's token count alone does not settle its value. After every change, check with cache diagnostics that the cached prefix is still intact.